**Q: I've done forecasting for years, and half of what matters is in my head, not in the spreadsheets. Does that belong in a Claude Cowork prompt, or is it overkill?**

It belongs in the prompt. Besides the deliverable and the inputs, a good Claude Cowork prompt names the additional specifics or nuances Claude needs to get the job done, including insights from your expertise that Claude might not see. For example:

"I want to see base, best, and worst case scenarios that also account for the 3 new locations we opened in Q3 last year."

That single sentence does two jobs. It directs Claude on the type of output you want, which is three scenarios, and it supplies a key piece of your own knowledge, the 3 new locations.